**Worked example: an Owner takes a company through the Claude Enterprise seat migration**

Priya is an Owner of a Claude Enterprise organization whose Standard and Premium seats are about to be converted by Anthropic to the single Claude Enterprise seat. Her company provisions users with SCIM from its identity provider (IdP) and has an integration that uses a Compliance API key.

A week ahead, a design lead asks for a higher spend limit for his group. The request comes to Priya because only the Primary Owner or an Owner sets spend limits, at any level. She opens Organization settings → Usage and reviews all three levels of the hierarchy: Organization, covering the entire org; Group controls, covering groups with role-based access controls (RBAC); and Individual, covering one specific user. She raises several limits, since after migration they count all usage instead of usage credits only.

A colleague in IT proposes renaming the IdP group "Design Premium" to "Design". Priya warns that once the IdP name stops matching what is configured in Claude.ai, members of that group lose access to the organization until the group mappings are updated. They agree to re-sync the group right after the rename.

The developer who maintains the integration asks whether the key must be replaced. It does not: Compliance API access and existing keys keep working, and that API does not reference seat types.

On migration day, some users cannot reach Claude while the conversion runs. When it finishes, Priya asks all employees, including the Primary Owner and the other Owners, to log out and log back in so that legacy settings are not cached.